The `submit-solution` skill is an instruction file for Claude stored at `agent-decomposition/.claude/skills/submit-solution/SKILL.md` in the GitHub repository anthropics/cwc-workshops. It belongs to StockPilot, a Code with Claude 2026 workshop in which attendees decompose an inherited inventory-management agent. The skill guides an attendee through committing their decomposition, which lives in `agents/starter/agent.py`, and then opening a pull request that holds both their solution and their feedback on the workshop.